Claude fast mode, the faster inference configuration requested with `speed: "fast"`, cannot be combined with two other platform offerings. It is not available with the Batch API, so batch requests cannot use it. It is also not available with a Priority Tier commitment. Both exclusions are worth checking before planning a workload around fast mode's higher output tokens per second.